**Q: If my agent has to deal with a huge log file, how does it get the useful parts into context? Do I paste everything into the prompt?**

You don't need to. Anthropic's September 29, 2025 article on the Claude Agent SDK says an agent needs more than a prompt: it must be able to fetch and update its own context. One way is agentic search over the file system. When Claude encounters large files such as logs or user uploads, it decides how to load them into context by using bash scripts like `grep` and `tail`. As a result, the agent's folder and file structure becomes a form of context engineering. Anthropic's example email agent might keep previous conversations in a folder called 'Conversations' and search it when asked.